# Design Note: Error Handling in an Admin Tool for Claude Code Managed Settings

Our tool calls `POST /v1/organizations/claude_code/managed_settings/configuration` to change the Claude Code managed settings mode or the order of RBAC Groups (role-based access control groups). The API is in beta, is limited to Claude Enterprise organizations, and requires `anthropic-beta: ce-claude-code-managed-settings-2026-10-06`.

**Branch on the code, not only on the status.** Several different failures share HTTP 400, so the tool reads `error.details.error_code`:

| Code | Status | What the tool does |
|---|---|---|
| `request_body_timeout` | 400 | Reports that nothing was done, and suggests a smaller body or a faster connection |
| `settings_document_limit_exceeded` | 400 | Shows the cleanup options below |
| `settings_history_limit_exceeded` | 400 | Directs the operator to support |
| `cmek_key_disabled` | 400 | Displays the code |
| `sandbox_egress_restricted` | 403 | Displays the code |

**Cleanup options for the document limit.** Unused settings documents count toward the organization's limit, and an owner can remove them in claude.ai. A document is also freed by deleting a group's settings or clearing the default settings, as long as nothing else uses that document. The message must add a caveat: none of this helps if the organization has also reached its settings history limit, the cap on stored versions of its settings documents, which nothing in the API or claude.ai lowers.

**Automatic retries.** The tool repeats a write after `503`, because the write may have applied and repeating it is safe. After `409` it does not resend the same body. The group order has changed since the read that supplied `rbac_group_order_version`, so the tool reads the order again and then retries.